"Active (legacy)" is the status that Anthropic assigns to Claude Fable 5 on Claude Platform. The model is still available, although Claude Fable 5.2 is now the current Fable model. Two dates go with this status. The release took place on June 9, 2026, and retirement is set for not sooner than June 9, 2027, one year later. The second date is a lower bound, so it names the earliest possible day and not a confirmed one.